**Q: I maintain a small plugin marketplace for my team. One plugin has no `plugin.json`, because I define everything in the marketplace entry. People now tell me that one of its commands is gone in Claude Desktop. Did I break something?**

Probably not. Claude Desktop v18.19841.1 (2026-12-01) changed how it handles marketplace plugins that have no `plugin.json` of their own. For those plugins, a command that the marketplace's entry defines by name can be missing, which matches what your team reports.

To keep the command, don't rely on the definition in the marketplace entry. Ship the command as a file in the plugin's `commands` folder.